# Following one web search request from send to answer

A single call to the Claude Messages API with the web search tool can contain several searches. This walkthrough traces one request, written with the Anthropic Python SDK for Claude Opus 5.6.

```python
import anthropic

client = anthropic.Anthropic()

response = client.messages.create(
    model="claude-opus-5-6",
    max_tokens=4096,
    messages=[
        {
            "role": "user",
            "content": "Search for the current prices of AAPL and GOOGL, then calculate which has a better P/E ratio.",
        }
    ],
    tools=[{"type": "web_search_20260318", "name": "web_search"}],
)
print(response)
```

**Stage 1: the tool is declared.** A type and a name are all this tool entry needs. Web search is a stable tool that gives Claude direct access to real-time web content, including information beyond its knowledge cutoff.

**Stage 2: Claude Opus 5.6 reads the prompt and decides whether to search.** Two triggers are present here. Share prices are current, changing figures, and the user explicitly asked for a search. Recent news and details about organizations, people or products that might have changed are triggers of the same kind.

**Stage 3: the API runs the search.** On `web_search_20260209` and later versions, `allowed_callers` defaults to `["code_execution_20260120"]`, so the search runs from inside code execution. This is dynamic filtering, in which Claude writes and runs code that filters results before they reach the context window. The API provisions that code execution automatically, which is why `tools` has no code execution entry. These calls add no charges beyond standard token costs.

**Stage 4: the cycle may repeat.** The API hands results to Claude, and further searches can follow within the same request.

**Stage 5: the turn ends.** Claude gives its final response, with citations for the sources drawn from the search results.